The JuzPost - Social Media Scheduler plugin for Claude includes five components. One is a connector named Juzpost, which connects to www.juzpost.com. Two are skills: `setup`, which handles connecting and access problems, and `social-media-scheduler`, which drafts, schedules and publishes posts. The remaining two are commands: `/post` drafts and schedules one post, and `/queue` shows scheduled, failed and draft posts.